The bucket, its encryption key, and the roles are the three resources that must stay in place for Enterprise Frontier Safeguards (EFS, beta) customer-owned storage on Amazon S3, which holds a workspace's Sealed Safety Data. If something deletes one of them, the bucket stops working. Before you begin setup, make sure no automation in the cloud account deletes them. The team that manages the account is the one to check with, since some test accounts have a cleanup job.